**Troubleshooting: which topic in "Building with the Claude API" addresses your problem?**

Each entry below pairs a difficulty in a Claude API project with the matching material in the Claude Academy course "Building with the Claude API". Keep in mind that the course is retiring soon.

**You edit a prompt and cannot tell whether it improved.** Study prompt evaluation workflows. The course shows how to design and run them using test dataset generation and automated grading systems.

**The prompt itself is disorganized or vague.** Among the prompt engineering techniques taught are XML tag structuring, example-based learning and clear directive formulation.

**Latency is high, or API usage needs optimizing.** Prompt caching strategies are the course's topic for both goals.

**The input is not plain text, or answers need references.** Look at the coverage of Claude's extended features: image analysis, PDF processing, citation generation and extended thinking mode.

**Your retrieval-augmented generation (RAG) system is not ready for production.** RAG supplies retrieved text to the model, and "RAG and Agentic Search" is the course's implementation guide for production systems of this kind. It treats text chunking (splitting documents into pieces), embeddings, hybrid search with BM25 and multi-index architectures.

**A multi-step system is hard to structure or to debug.** "Agents and workflows" deals with architecture patterns for autonomous AI systems, namely parallel execution, operation chaining and conditional routing, and it includes effective debugging strategies. If the open question is how much freedom the system should have, the course covers the design of deterministic workflows as well as flexible agent systems.